**`workspace.example.yaml` and the utility pod**

`workspace.example.yaml` is a Binder Gauntlet file (anthropics/life-sciences) that shows the shape of two Kubernetes objects for Route B, the batch-job route: the work volume and a small utility pod. The pod mounts the same volume as the jobs and sleeps. Small inputs go onto the volume and small outputs come back by running `kubectl cp` against it. Short CPU commands, for example listing a folder or running a scoring script over confidence files, are executed in it with `kubectl exec`.